**Q: I remember using the analysis tool in Claude.ai a while back to crunch some numbers. I heard Anthropic is phasing it out. Is that right?**

Yes. Anthropic added an update dated November 5, 2025 to its original announcement of the analysis tool, and it reads: "The analysis tool is being replaced by more powerful code execution capabilities." The analysis tool was the Claude.ai feature, introduced on October 24, 2024, that let Claude write and run JavaScript code for data work. As of the November 2025 update, the replacement was described as in progress, with code execution named as the successor. Anthropic said code execution can run all the same analysis.